Hoping to skip both the browser and Terraform, a backend developer at a plant-identification app sketches a script of HTTP calls that would create a Google Cloud bucket for Claude safety data from start to finish.

That plan won't cover the whole job. Customer-owned storage in Enterprise Frontier Safeguards (beta) keeps a workspace's Sealed Safety Data in her own Google Cloud Storage bucket, and Terraform creates that bucket on either route. On the Claude Console route, she creates it with Terraform and connects it in the Console. On the Admin API route, the order is:

1. Register the bucket with the Admin API.
2. Create it with a Terraform file from the Claude Console.
3. Activate it with the Admin API.

Her script can handle steps 1 and 3. An Organization Admin still has to get the Terraform file from the Claude Console.